**Paying fresh-input processing for the new instruction only**

The goal is to steer a long Claude Messages API conversation while its earlier turns continue to be read from the prompt cache. That works if the prefix stays as it was and the new text goes last. The cache entry from the prior request then still matches, and fresh processing covers just the added message. Appending a message with `role` set to `"system"`, a mid-conversation system message, does this. Supported models include Claude Fable 5.2 and Claude Haiku 5.5; on a model without support, migrate or use the top-level `system` field.